Every morning, the tech lead of a mobile game studio scrolls through what her five teammates changed the day before so that she can give a short report at the daily meeting. She would like that digest written for her.

The marketplace listing for Claude's Engineering plugin names "Standup Summary" as one of its uses. A standup is a brief, regular team status meeting. The listing's example prompt reads:

```
Summarize our team's recent commits and PRs into a standup update
```

Commits are saved changes to a codebase, and PRs are pull requests, meaning proposed changes submitted for review. The prompt points at those two records of recent work and asks for them to be condensed into an update, which is the job she has been doing by hand. The plugin's "Add to Claude" link is at claude.com/marketplace/plugins/engineering.